**Why Lindy chose Claude as its default model**

Lindy, an AI agent automation platform, chose Claude as its default model after extensive evaluation and implemented Claude Sonnet 3.5 in that role. Head of Engineering Luiz Scheidegger said in Anthropic's case study: "Claude models simply performed better in our evals and use cases." By his account, they better navigated ambiguity in large context windows and made better tool calls in complex workflows such as calendar management and natural language conditions.